In some organizations, members using Claude and Claude Code never run into a per-seat usage cap, and the bill instead follows what was consumed, charged at API rates. That arrangement belongs to the usage-based Enterprise plan, and self-serve Enterprise counts as one. It does not describe Team plans or Enterprise plans billed by seat.